**Surely a personal key is never enough for the Claude Code Analytics API? I was told that only dedicated admin keys work.**

That is too strict. The Claude Code Analytics API (the Admin API endpoint for an organization's daily Claude Code metrics) accepts a personal key or a service account key, on one condition: the key has to be scoped to the organization. A key scoped to a single workspace won't authenticate. Also check whom the key belongs to. A personal key has the permissions of its user, and a service account key has the permissions of its service account. The other accepted credentials are a Console Admin API key and an access token with the `org:admin` scope.